A developer at a food delivery company wrote a small throttle that copies the remaining-requests number from every Compliance API response into one global variable and treats it as the shared 600-per-minute budget. After certain calls the number drops sharply, and every job pauses for no clear reason.

Those calls go to the Security posture endpoint of Anthropic's Compliance API, which has a lower limit of its own in addition to the shared one. On its responses, the `anthropic-ratelimit-requests-*` headers (`-limit`, `-remaining`, `-reset`) do not always describe the shared budget. If a limit refused the request, they describe that limit. Otherwise they describe whichever of the two, shared or endpoint-specific, has fewer requests left.

The throttle can track Security posture readings separately and look at `anthropic-ratelimit-requests-limit` alongside the remaining count, instead of overwriting the shared figure.